An analyst unzips a reference download and finds text with no commas or tabs, where each field simply occupies a fixed number of characters. She needs it loaded as a table like the others.

The fraud-detection skill in Anthropic's anthropics/healthcare repository handles this in `fetch-reference.js`. A `zip` entry that is fixed-width or otherwise non-CSV gets a `preprocess:` step. The function `preprocess(dir)`, for example `fixedWidthToCsv()`, runs first and writes a clean CSV with a header. The `ingest:` step then reads that CSV normally.

The skill's `aoc` table is the existing model to follow. Its file is fixed-width with no delimiter, so it uses:

```
preprocess: fixedWidthToCsv(…)
```

That step produces `aoc.csv`, which plain `read_csv` then loads into DuckDB with no special handling for the original layout.